**Q: I'd love to see whether our live traffic invalidates Claude's earlier thinking blocks, but I can't have production behavior change while I look. Is there an observe-only option?**

Yes. Send the beta header `anthropic-beta: thinking-binding-controls-2026-08-01` and leave `thinking.block_binding` out. The header by itself doesn't turn on preserved-thinking enforcement and doesn't change what the model receives. On a request that gets no error (possible on Claude Fable 5.1 with the field unset, for example), the Claude API records the check and lists each block that failed as a `thinking_mismatch_allowed` entry in the response's top-level `input_transformations` array. That makes header-only requests the zero-risk way to find history edits in production traffic.